**The boto3 `bedrock-runtime` client**

`boto3.client("bedrock-runtime", ...)` creates the Python client that connects to the Bedrock runtime service, which is how you call Claude on Amazon Bedrock. Install the boto3 library with `pip install boto3`, import it, and pass the service name along with an AWS region through `region_name`. The client signs requests with your AWS credentials, so those need to be configured beforehand.

```python
import boto3

client = boto3.client("bedrock-runtime", region_name="us-west-2")
```